**Who controls throughput, and how fast it can grow**

A team is about to launch a trivia app whose questions are written by Claude, and it expects traffic to jump on launch day. The app calls Claude Models on Google Cloud (Anthropic managed), the Claude API run by Anthropic and reached through a Google Cloud project. The lead developer assumes Google Cloud decides how much traffic is allowed.

Anthropic manages the rate limits for this offering, while Google Cloud handles access and billing. A second constraint matters for a sudden launch: the offering is also subject to ramp limits, which cap how fast the Anthropic organization's token usage on a model can grow. The team therefore has two things to plan for, the rate limits themselves and the speed of growth on each model. To see the current rate limits, the developer opens the Claude Console and goes to `platform.claude.com/spending/rate-limits`.